Claude Tag may need to be turned on for a Slack channel before Claude responds. If you have invited Claude with `/invite @Claude`, tagged it, and received no reply, contact whoever manages Claude Tag for that channel. Ask them to turn Claude on for the channel, and then tag Claude again.